**Automatic caching is already on. When would I ever set a breakpoint by hand?**

Two situations call for an explicit breakpoint, which is a marker that you place on the static prefix of a Claude API request:

- Many independent conversations share the same prefix, as with one assistant prompt that serves all of your users.
- The layers of the prefix change at different rates, for example tool definitions that rarely change alongside reference text that is revised more often.

Automatic prompt caching comes first, and the explicit breakpoint is the step beyond it. One condition applies in both situations: nothing dynamic may sit above the breakpoint. Per-request values such as a user's name or today's date belong in the user turn. If your cache already reads well, it needs no change.